**The `admin_audit` table**

The Claude apps gateway's `admin_audit` table holds the mutation trail for spend limits. That trail records who changed which cap, with before and after snapshots, and the admin API's `/audit` endpoint returns it newest first. Retention is governed by `admin.audit_retention_days`, which defaults to 365 and is enforced by an hourly sweep. At its default value in `gateway.yaml`, the setting reads:

```yaml
admin:
  audit_retention_days: 365
```